**Lab values that count as derived, not raw**

Fold change and relative quantities from qPCR are derived values, not direct readings. So are DIN/RIN integrity numbers, region concentrations and average sizes from electrophoresis. Plate readers contribute %CV and concentrations taken from a standard curve, while spectrophotometers contribute the 260/280 ratio and concentration computed from absorbance. For cell counters, the derived fields are viability % and cell density adjusted for dilution. All of these appear as common calculated fields in the `instrument-data-to-allotrope` skill in Anthropic's anthropics/knowledge-work-plugins repository.